**Q: I'm new to srt. My script on Windows can't find environment variables that I set in my shell, and %TEMP% points somewhere odd. Is something broken?**

That is how Anthropic Sandbox Runtime (srt) is designed to work on Windows, where support is alpha. The sandboxed child runs as the separate `srt-sandbox` account, so it inherits that account's isolated profile. `%USERPROFILE%`, `%TEMP%` and the `HKCU` registry hive all belong to the sandbox account rather than to you. The child also gets a fresh environment, and only two things are overlaid on it: the `PATH` of the broker (the side of the `srt-win.exe` launch that starts the runner as `srt-sandbox`) and the proxy variables that srt generates. Other variables from your shell are not part of that overlay.